Access Transparency has a coverage limit that matters to users of Enterprise Frontier Safeguards (EFS, in beta) on Google Cloud's Agent Platform: it does not cover requests to Claude Models on Google Cloud (Google managed). An organization that sends its Claude requests to that Google-managed offering should treat them as outside the scope of Access Transparency.